"Nobody talks like this," an electrician says about a sales email that promises comprehensive solutions tailored to a client's unique needs. He wants drafts that sound like him on the phone.

Anthropic's small-business plugin handles this in the Slop Test, a reference file of its outreach-composer skill that lists patterns making copy read as machine-written. The first of its four fast checks asks, "Would the owner say this sentence out loud?" The file tells Claude to read each sentence aloud in the owner's voice and to rewrite it if it sounds like a brochure. It explains the check by calling business email that nobody would ever say "the most common tell there is." For the electrician, the standard for each line of a draft is whether he would actually speak it.